`presentation.py` and `streaming.py` are two modules of `commerce_common`, the shared package in Anthropic's anthropics/commerce-agents repository. The first holds `PresentationComponent`, `PresentationExtension` and `run_presentation`, together with `enrich_partial` for `ui_partial` frames. The second holds `AgentEvent`, `ToolOutcome` and `to_sse`. Its module docstring contains the list of events.